Late delivery from the Activity Feed means a missing activity may still turn up, so two mismatches in the Compliance API's daily Security posture check get time before a stand-in record, or placeholder, is stored and flagged. When the response shows an attestation you have no activity for (row 10), the clock starts at `attested_at`. When it shows `failed` with `current_value` `null` and you lack a `control_failed` attestation (row 11), the clock starts at the first run showing that `status`. Outside your first run, you read the feed again and allow the 15-day wait, which matches the daily re-read's reach.